**Our network blocks traffic to Anthropic because we use Claude Code through Microsoft Foundry. Does WebFetch contact Anthropic before loading a page, and can we stop that?**

It does. By default, WebFetch runs a domain safety check that sends each requested hostname to `api.anthropic.com` before fetching. To skip it, set `skipWebFetchPreflight` to `true` in any Claude Code settings file:

```json
{
  "skipWebFetchPreflight": true
}
```

The setting is meant for environments that block traffic to Anthropic, such as Amazon Bedrock, Google Cloud's Agent Platform, or Microsoft Foundry deployments with restrictive egress. With `false` or no value, the check runs.

Be aware of the trade-off: once the check is skipped, WebFetch attempts any URL without consulting the blocklist. If you need to restrict which domains it can fetch, pair the setting with `WebFetch` permission rules.